Two installs of the same autocomplete widget behave differently, and Farid, who supports it, cannot see why. On one machine, asking the session for its command list midway through returns newly found commands. On the other, the answer never changes from what was there at the start.

The difference is the TypeScript Agent SDK version. `SDKCommandsChangedMessage` (`type: "system"`, `subtype: "commands_changed"`) is emitted when the available commands change mid-session, and it carries the full updated list. On Agent SDK v0.3.216 or later, calling `supportedCommands()` after that message returns the same updated list, because the method tracks the latest push. In earlier SDK versions, `supportedCommands()` returns the snapshot captured at initialization and never reflects mid-session changes.

Farid can move the stale install to v0.3.216 or later. The widget can also take its list from the `commands` array of each `commands_changed` message, replacing whatever it had cached.